`"metadata": null` does not clear an agent's metadata in the beta Update Agent endpoint for Claude Managed Agents on Amazon Bedrock, and it should not be sent. The service either ignores the null or fails the request with a 400 error and saves nothing. Clearing the metadata takes one null per key. For an agent whose only key is `foo`, the body that empties its metadata is:

```json
{"metadata": {"foo": null}}
```